# Glossary for builders of tool-using Claude agents

**Agentic loop.** The code that keeps calling the Claude API, running the tools Claude requests and returning results until `stop_reason` is no longer `"tool_use"`.

**Dispatcher.** In a hand-written Python loop, the function that routes a tool name to its implementation, such as `run_tool(name, tool_input)`. An error-aware dispatcher finishes with `raise ValueError(f"Unknown tool: {name}")`. The loop catches that exception and passes it on to Claude with `is_error` set, exactly as it treats every other failing tool.

**Error result.** A `tool_result` block with `is_error: true` that carries a failure message, for instance about a malformed date or an event refused for having too many attendees. Sending one replaces crashing, and it lets Claude retry with fixed input, request clarification from the user, or explain what cannot be done.

**Per-call error handling.** Placing `try/except Exception as exc` around the execution of each single `tool_use` block, so that every call Claude made gets an answer even if one breaks. All outcomes are gathered in one `tool_results` list and sent as one user message, after `response.content` has been appended as the assistant turn.

**Tool runner.** The SDK abstraction that replaces the hand-written loop, available on the beta messages client. Python spells it `client.beta.messages.tool_runner()` and TypeScript `client.beta.messages.toolRunner()`. Java uses `client.beta().messages().toolRunner()`, PHP `$client->beta->messages->toolRunner()`, C# `client.Beta.Messages.ToolRunner()` and Go `client.Beta.Messages.NewToolRunner()`.

**Final message.** What the Python runner's `.until_done()` returns. Its `content` is a list of blocks, and the text blocks hold Claude's answer:

```python
for block in final_message.content:
    if block.type == "text":
        print(block.text)
```